Retiring a note and erasing a note for good are two separate actions in KoalaFix, the shared memory connector for software teams listed in the Claude marketplace. A user may also need to dismiss an item, undo, or resolve a disagreement. All five of these actions go through a single KoalaFix tool, and its name is `settle`.